**My program loads its Anthropic key itself at startup, so it's just a string I'm holding. How does it reach the Rust client?**

Hand it to the client builder. The Anthropic Rust SDK (beta) lets you configure a client in code by starting from `ClientBuilder::from_env()`, chaining `.api_key(...)`, and finishing with `.build()?`:

```rust
use anthropic::ClientBuilder;

let client = ClientBuilder::from_env()
    .api_key("my-anthropic-api-key")
    .build()?;
```

Substitute your key for the placeholder, and keep the `?`, because `build()` returns a result. `ClientBuilder` has other settings you can chain the same way. `.base_url("https://gateway.example.com")` points the client at a different address, and `.credentials(...)` accepts an async function that fetches your own access tokens.